A support team's automation engineer already holds the ID of one Zoom to-do item. Depending on what happens with a ticket, his script must read that item, change some of its fields, or remove it.

All three actions in the Zoom Tasks API use one path, `/tasks/items/{taskId}`, where `{taskId}` is the task's identifier. The partner-built Zoom plugin in Anthropic's knowledge-work-plugins repository lists them in its Tasks reference:

```
GET    /tasks/items/{taskId}
PATCH  /tasks/items/{taskId}
DELETE /tasks/items/{taskId}
```

GET gets the task details, with operation ID `getTaskDetail`. PATCH updates task fields, with operation ID `updateTask`. DELETE deletes the task, with operation ID `deleteTask`. Each path goes after the base URL `https://api.zoom.us/v2`, so his script builds one URL and chooses the method according to the ticket's state.